**Q: I reuse one chat message builder in Zoom's Windows Meeting SDK. Calling `ClearStyles()` between messages is the recommended reset, isn't it?**

No, the call to make between messages is `Clear()`. The two methods on `IChatMsgInfoBuilder` have different scopes: `ClearStyles()` clears all styles, while `Clear()` clears all properties. Reusing the builder is allowed, and the Windows chat example in the partner-built Zoom plugin (Anthropic's knowledge-work-plugins repository) lists builder reuse among its common pitfalls, advising `Clear()` between messages. The method that finishes a message is `Build()`, which builds the `IChatMsgInfo` object that the chat controller sends.

```cpp
IChatMsgInfo* msgInfo = builder->Build();
if (msgInfo) {
    g_chatController->SendChatMsgTo(msgInfo);
}
builder->Clear();  // before the next message
```

Here `g_chatController` is the example's `IMeetingChatController*`.